Prompt caching on the Claude API, with a cache breakpoint at the end of each request and the 5-minute cache lifetime, follows a simple pattern in an agent loop. Each request reads the previous request's prompt from the cache and writes the rest. The first request writes its whole prompt, and so does any request that starts more than 5 minutes after the one before it. Anthropic priced its Claude Opus 5.5 elapsed-time runs on this basis.